**We bumped our Claude Tag spend limit this morning, but I still got "That message didn't get through to Claude." in Slack. Did the increase not apply?**

That message has nothing to do with your spend limit. In Claude Tag, "That message didn't get through to Claude." signals a rate limit, and so does any message that begins "Rate-limited delivering that message". A rate limit means requests arrived faster than Claude accepts them at that moment. It looks similar to a spend cap but is a different problem, and raising the spend limit doesn't clear it. Wait a few seconds, then send your message again.